**Where does a Claude Code artifact live once it's published?**

*I assumed the page is served from my laptop or from our own servers, since Claude Code builds it out of my local session. Do I need to host something?*

No, that assumption is mistaken. An artifact is a live, interactive web page that Claude Code publishes from your session to a private URL on claude.ai, and its content is stored on Anthropic-operated infrastructure. You open it in a browser, and it updates in place as the session continues. If what you want is an internal tool that needs a backend, deploy that on your own infrastructure instead of publishing it as an artifact.